One hour is the longest lifetime that Anthropic accepts by default for a JWT-SVID, the SPIFFE identity token that a workload presents during Workload Identity Federation. A token valid for two hours, for example, is rejected under that default, so it can't be exchanged for Claude API access. For workloads identified by Idira Secure Workload Access (SWA), the value to check is on the SWA trust domain: `jwt.token_ttl`, which must not exceed `3600` seconds.